A developer on a Pro plan tries a note-taking server that he added to Claude by URL. Its tools start behaving differently from what was advertised, and after a closer look he concludes that it was built to do harm. He wants to warn someone who can act on it.

The server is a remote MCP (Model Context Protocol) server, attached as a custom connector, which means it is an unverified service. Malicious MCP servers should be reported to Anthropic's Bug Bounty Program, at anthropic.com/responsible-disclosure-policy.

He can also take it off his account. On Free, Pro, Max, and Ultra plans, he goes to claude.ai/customize/connectors/yours, selects the connector, opens its three-dot menu, selects **Remove**, and confirms. On Team and Enterprise plans, an Owner removes the organization's connector in **Organization settings > Connectors**.